**Which Compliance API call do I use to fix a failing Security posture control, or at least record an accepted risk from a script?**

The Compliance API's access to Security posture covers neither. That access is for reading: the changes that the page records, current results, and attestations. It cannot create an attestation, which is a person's recorded statement about a control, such as Accepted risk (`accepted_risk`). Someone who is allowed to attest has to do that on the Security posture page in claude.ai.

Security posture doesn't fix settings either. It compares your organization's Claude settings with Anthropic's recommended security controls and reports on them, leaving the settings unchanged. A script can therefore notice a failing control, while a person records the accepted risk on the page.